**MCP communication system**

The communication system of the Model Context Protocol (MCP), the protocol that connects Claude to external services and data sources, is transport-agnostic, which means it is not tied to one particular transport. MCP clients and MCP servers talk to each other by exchanging messages, and the protocol has message types that are used between the two sides.